A freelance copywriter was told to sound "confident," and the client then complained that her draft read as arrogant. She needs to know where each trait stops. The "We Are / We Are Not" table addresses this. In the guideline-generation skill of Tribe AI's Brand Voice plugin for Claude Cowork, it is the core brand identity anchor, pairing every attribute with its counter:

```markdown
| We Are | We Are Not |
|---|---|
| [Attribute — e.g., "Confident"] | [Counter — e.g., "Arrogant"] |
| [Attribute — e.g., "Approachable"] | [Counter — e.g., "Casual or sloppy"] |
```

These two pairs are examples. The skill tells Claude to derive the real attributes from the most consistent patterns across the sources provided, and each row should have supporting evidence. The client's table would therefore reflect the client's own materials.